About 1.5 to 2 minutes per slide is the pace for a deck that someone will present live, and time should be left over for questions if there will be any. The length of the talk therefore determines how many slides to make. This guideline appears under the heading phrase "Size a live deck to the talk" in the pptx skill, the PowerPoint instructions that Anthropic publishes for Claude in its anthropics/skills repository.